When an owner using Anthropic's small-business plugin says "catch me up on the business" or "what am I missing," or asks for a Friday recap, a daily brief, a snapshot, or simply how the business is doing, the request goes to the business-pulse skill. One kind of request takes another route. Asking for a start-of-week briefing leads to /monday-brief, and business-pulse then runs as that command's first link.